**Why several chat messages can get a single answer (TypeScript Agent SDK)**

Suppose a user sends two more messages while Claude is still responding in a chat built on the TypeScript Claude Agent SDK. With streaming input, those messages reach the session through the async generator passed as the `prompt` of `query()`, and they can end up sharing one response. An application shouldn't assume one response per message in that situation. To control the point at which Claude reads a message sent mid-response, set that message's `priority` field.